**I added one new telemetry header in Claude for Government, hit save, and the Authorization header I'd entered last month is gone. Bug?**

No, that's how **Telemetry headers** behaves. This setting on the admin portal's **Config** page holds the headers that each Claude for Government product sends with every telemetry request to your OpenTelemetry collector. Saving it doesn't merge new entries with old ones: the headers you enter replace all of the saved headers.

To fix it, open the setting, enter the Authorization header again along with the new one, and save. Do the same whenever you add or change a header, entering the complete set each time.